`ant apply`, the `ant` CLI command that provisions the agent and environment for the Slack × Claude Managed Agents quickstart in anthropics/claude-quickstarts, needs Anthropic credentials from one of two places. The user can log in with `ant auth login`, or can export `ANTHROPIC_API_KEY` in the shell. The command does not read `.env`, so a key kept only in that file will not authenticate it.